**Reviewing a PR that adds the Claude Managed Agents session tool runner. If we deny a custom tool call, can I count on the runner never executing it?**

Check the SDK version before you count on that. The session tool runner, created with `client.beta.sessions.events.tool_runner()` on the `AsyncAnthropic` client, is meant to run the custom tool calls that are allowed. An older runner, however, can run a call that was denied. Use the latest Python SDK (the `anthropic` package) wherever the runner is deployed, and look for an old pinned version in the PR's dependencies.

Confirm also that the PR's own event loop answers paused `agent.custom_tool_use` events, those with `evaluated_permission == "ask"`. The runner doesn't send confirmations, so the allow or deny decision has to come from that loop.